The create-cowork-plugin skill from Anthropic lists design questions for skills and agents in Phase 3 of its plugin-building workflow. For a skill, Claude asks which user queries should trigger it, which knowledge domains it covers, and whether it should include reference files for detailed content. If the skill represents a user-initiated action, Claude also asks which arguments it accepts and which tools it needs (Read, Write, Bash, Grep, etc.). For an agent, the questions are whether it triggers proactively or only when requested, which tools it needs, and what its output format should be.